The audit log export and the Activity Feed are where a Claude Enterprise administrator checks for new sign-ins after sending `POST /v1/organizations/users/{user_id}/sign_out` (a beta Admin API endpoint) for a lost device. If a sign-in appears after the first request, or the person was signing in to an app such as Claude Code, send the request again after 5 minutes. Warn the member beforehand, because the second request also ends any session they have started since.